**Found the block entry behind my `credential_host_restricted` error in Claude Tag. It lists several hosts. How do I free just mine?**

First confirm two things: your credential needs the host, and lifting the block is safe everywhere that the entry's Bundle applies. If you don't need the host, drop it from the credential request and leave the entry alone.

Otherwise, update the domain entry through the Claude Tag API (beta, Claude Enterprise organizations only) so that it lists only the hosts that must stay blocked. Replace any wildcard that covers your host with those specific hosts. When no hosts need to stay blocked, delete the entry. If the API refuses the update or the deletion, make the change in claude.ai.